# Decision guide: which Snowflake SQL API options to set

A call to `POST /api/v2/statements` on the Snowflake SQL API v2 has many optional settings. The guidance below comes from the snowflake-api skill in Anthropic's claude-tag-plugins repository.

**Should the token type be declared?** It is a free choice. `X-Snowflake-Authorization-Token-Type` accepts `KEYPAIR_JWT`, `OAUTH` or `PROGRAMMATIC_ACCESS_TOKEN`, and Snowflake infers the type from the token when the header is absent.

**Might the request be sent twice?** Supply `requestId`, a UUID that provides idempotency, and use `retry=true` to dedupe against that prior ID.

**Is waiting on the POST undesirable?** Use `async=true` to get `202` immediately. Otherwise the POST blocks for a fixed period of roughly 45 seconds before falling back to `202`, and the `timeout` field does not alter that period.

**Does execution time need a cap?** Set `timeout` in seconds, and a statement exceeding it is cancelled with `408`. Left out, it takes the account's `STATEMENT_TIMEOUT_IN_SECONDS`. A value of `0` means the maximum, 604800 seconds.

**Are the user's defaults the right context?** If so, omit `database`, `schema`, `warehouse` and `role`. When they are set, case matters only for objects created with a quoted lowercase name.

**Are there values or session settings to pass?** Use `bindings`, a map of `{type, value}` keyed by strings starting at `"1"`, and `parameters`, whose values are all strings. Sending several `;`-separated statements in the required `statement` field calls for `MULTI_STATEMENT_COUNT`.

**Should `resultSetMetaData.format` be set?** There is no need. The `/api/v2/` endpoints ignore it and always report `"jsonv2"`.